# Two positions in an architecture debate: Anthropic-operated or AWS-operated Claude

A platform team with an AWS account has to pick a default route to Claude. Two architects argue the options.

**The case for Claude Platform on AWS.** The first architect starts from timing. On Claude Platform on AWS, Anthropic runs the inference stack, and new features typically arrive on the same day as on the Claude API, apart from some feature limitations. Both Amazon Bedrock offerings, `bedrock-mantle` and `bedrock-runtime`, receive features on the Amazon Bedrock release schedule instead. She accepts that Anthropic is the inference data processor on this route and that Anthropic manages the rate limits and quotas.

**The case for Claude in Amazon Bedrock.** The second architect starts from control. AWS operates both Bedrock offerings, processes their inference data, and manages their rate limits and quotas. Bedrock runs entirely on AWS-controlled infrastructure, with AWS as the operating party. He points out that some conditions settle the question outright: an organization that needs AWS-operated Claude belongs on Bedrock, and so does one that requires FedRAMP High or needs AWS as its sole data processor, as some organizations in regulated industries do.

**Where they agree.** Those conditions come first, and release timing matters only when none of them applies. They also agree that the choice does not have to be exclusive. Claude Platform on AWS draws on a capacity pool of its own, separate from the pools behind Amazon Bedrock and the first-party Claude API. A team can run workloads on more than one of these platforms and fail over from one to another.